Reliable knowledge cutoff is the date through which a Claude model's knowledge is most extensive and reliable. Training data cutoff describes the broader range of data used. For the latest models the two dates coincide. Claude Opus 5.6 and Claude Sonnet 5.6 have Oct 2026 for both, while Claude Fable 5.2 and Claude Haiku 5.5 have Jun 2026 for both.